Developers who get better at agentic coding come to understand model capabilities more deeply and see how harness design is evolving at the frontier, and they can carry those lessons into the agents and products they build. That argument supports a flywheel in which building with AI helps a startup create disruptive products with AI. Michael Segner makes the case in "The Claude Code guide for startups," dated August 20, 2026, where it is the fifth rule, titled "Prototype, dogfood, productionize."